`server.extensionFiles.secretName` is a value in the Kubernetes chart for the self-hosted Claude Managed Agents server. With the `oauth_exchange` credential supplier, which obtains short-lived tokens for a model gateway, this value names the Secret that holds the certificate files and any client secret. After you put the files in that Secret and name it in the chart, point `cert_file`, `key_file`, and `secret_file` at the files' paths under `/run/cma-server/extension-files/`.